**DeleteVault versus ArchiveVault: method and path**

DeleteVault deletes a vault, and ArchiveVault archives one. Claude Managed Agents (beta) exposes them as two distinct operations, which differ in both HTTP method and path:

```
DELETE /v1/vaults/{vault_id}            DeleteVault
POST   /v1/vaults/{vault_id}/archive    ArchiveVault
```

In both cases the target is the vault itself, meaning the store of credentials that Anthropic manages on the developer's behalf, identified by `vault_id`.